**What a marketplace owner can put in an entry**

Someone who runs a Claude Code plugin marketplace can set almost any plugin manifest field in a marketplace entry; only the directory listing fields are excluded. The entry also has fields of its own. When the listed plugin ships a `plugin.json`, the question arises whether the entry is allowed to contribute more components to it. One of the entry's own fields settles this. It is `true` unless set otherwise, and it is called `strict`.